**`key_types[]` on List API Keys**

`key_types[]` is an optional query parameter of the Claude API's beta List API Keys endpoint, `GET /v1/organizations/api_keys`, that filters by type of API key. It takes an array of `BetaAPIKeyType` values: `"legacy_admin"`, `"legacy_workspace"`, `"service_account"` and `"user"`. Note one exception in the listing: Admin API keys appear only if you ask for them with this filter.

```bash
curl -G https://api.anthropic.com/v1/organizations/api_keys \
    -d 'key_types[]=service_account' \
    -H 'anthropic-version: 2026-10-21' \
    -H "Authorization: Bearer $ANTHROPIC_API_KEY"
```